**Role names that start with `anthropic-efs-<RoleDigest>-`**

The prefix `anthropic-efs-<RoleDigest>-` on a bucket's role names shows that the bucket can receive Transcripts and Safety Cases. This check applies on Claude Platform to customer-owned storage, where Enterprise Frontier Safeguards (EFS, in beta) uses a bucket in your own cloud account. Fixed role names, such as `anthropic-efs-ingest`, mean that the bucket can't receive them. In that case, change to a new bucket and select it under both **Safety Case and Transcript storage** and **Sealed Safety Data storage**.